**Can the control and listen URLs point at a different database?**

*Hey folks, someone before me set `store.control_database_url` and `store.listen_database_url` on our self-hosted Claude Managed Agents 0.17.0 install, and they don't reach the same database as `store.database_url`. I assumed separate settings meant separate databases are fine. Will the upgrade mind?*

It will. When you upgrade from 0.17.0 or earlier, the migration or the server fails if these strings reach different databases. If you set `store.control_database_url`, point it at the same database as `store.database_url`, and do the same for `store.listen_database_url`. The rule concerns only the settings you've actually set. Make the correction in the new release's files, and check that each string also meets the general startup rules for hosts, ports, usernames, and passwords.